**Q: I noticed something called "command-development" inside the plugin-dev plugin. What is it for, and when is it supposed to kick in?**

It is a skill, at version 0.2.0, in the plugin-dev plugin of Anthropic's claude-plugins-official GitHub repository. It gives guidance on creating slash commands for Claude Code, which are reusable prompts stored as Markdown files. Its description says it should be used when a user asks to "create a slash command", "add a command", "write a custom command" or "organize commands". The description also lists requests for help with command structure, YAML frontmatter fields, dynamic arguments, file references and bash execution in commands. Interactive commands are covered too, including ones that use AskUserQuestion, along with user interaction patterns and command development best practices.